In a per-session `model` override, `inference_geo` names the inference geo that one Claude Managed Agents session uses. It goes inside the `model` object of `agent_with_overrides`, the `agent` form that adjusts an agent for a single session. The value takes effect for that session and is validated against the workspace's `allowed_inference_geos` at session create. An override without the field doesn't inherit the agent's pin: the session follows the workspace's default inference geo. In the Python SDK:

```python
session = client.beta.sessions.create(
    agent={
        "type": "agent_with_overrides",
        "id": agent.id,
        "model": {"id": "claude-opus-5-6", "inference_geo": geo},
    },
    environment_id=environment_id,
)
```